Suppose a tester gets an Anthropic model to produce policy-violating content on a topic unrelated to biology, or notices a different kind of model safety issue. That finding is out of scope for the Model Safety Bug Bounty Program, which deals solely with biological jailbreaks of Anthropic's Constitutional Classifiers. The right place to send it is Anthropic's Model Safety Disclosure Program.